**Q: Our managed settings tightened the sandbox, and now developers' SSH and cloud logins are unreadable to commands in Claude Desktop Code sessions. How do we give access back?**

This hiding applies in Claude Desktop 18.57950.2 and later. Change the Claude Code managed settings on the machine where the session runs, which is either the device or the SSH host. Set `parentSettingsBehavior` to `"merge"`, and add one of these:

* **The preset**: set `sandbox.credentials.preset` to `"none"`.
* **A list of paths**: in place of the preset, list paths such as `~/.ssh` in `sandbox.filesystem.allowRead`.

The preset has two caveats. It also opens Claude Code's own sign-in file, `~/.claude/.credentials.json`. It opens nothing while `blockReadsOutsideWorkingDirectories`, the key that limits reads outside the working directories, is on.